Claude made enterprise-wide deployment feasible for Otter through its mix of technical capabilities and competitive pricing, according to Anthropic's case study on the AI Meeting Assistant company. The study adds that Otter turns to Claude for many of its new features. It gives two reasons: Claude allows quick experimentation, and it offers an easy way to learn from customers whether a feature is useful or not.